**I set the thinking type to `between_tools` on Claude Sonnet 5.5. Does Claude Opus 5.6 understand that?**

No, Claude Opus 5.6 rejects the `between_tools` thinking type. In your Messages API requests, either leave out `thinking` or set its type to `"adaptive"`. Adaptive thinking is on in both cases.

Two further differences from Claude Sonnet 5.5 belong on your list. Claude Opus 5.6 has a data retention requirement that you must meet. Its default effort is also lower, `medium`, so requests that never set an effort level will run at a lower one after the switch. These are among the changes, and the migration checklist for Claude Sonnet 5.5 covers the full set.